**Q: I've spent a day moving `cache_control` markers around my Claude agent's prompt and the hit rate barely budges. What am I missing?**

Probably the architecture, which matters more than marker placement and should be fixed first. Claude API prompt caching matches the exact prefix, rendered as `tools`, then `system`, then `messages`. A change early in that order invalidates everything after it, whatever markers follow.

Check three decisions before touching breakpoints again:

1. **Frozen system prompt.** Dates, modes, and user names belong later, in `messages`.
2. **Same tools and model throughout a conversation.** Tools render at position 0, and caches are scoped to a model.
3. **Forks that reuse the parent's exact prefix.** A separate call for summarization, compaction, or a sub-agent should copy `system`, `tools`, and `model` verbatim and append its own content at the end.